**Which setting holds the MCP tunnel domain and ID? Claude Enterprise, one Helm install and one Docker Compose install, both wrong.**

On Helm, the keys are `tunnel.domain` and `tunnel.id` in your values. On Docker Compose, the variables are `TUNNEL_DOMAIN` and `TUNNEL_ID`, and you edit them in the `.env` file of the first host.

Have an Owner or Primary Owner read the right values from the correct tunnel's page in claude.ai, then change each one that is wrong. Stop there and leave the edit undeployed. The correction continues with getting credentials for the correct tunnel where they're needed, and deploying the new value is a separate step after that. If Argo CD drives the Helm install, turn off automated sync before editing.